**/recruiting-pipeline (Claude Cowork Human Resources plugin)**

`/recruiting-pipeline` is a skill in the Human Resources plugin for Claude Cowork. It runs the hiring-manager intake, meaning the conversation in which the manager describes a new position, and it produces a complete role specification. The skill arrives already structured to ask the intake questions in order and to write the result to a spec template.